# Predict the result: four scheduled tasks and a late automatic import

An administrator left the **Automatically import earlier third-party sessions** switch off when Claude Desktop users first signed in to an Enterprise Admin Console organization. Turning the switch on now migrates the devices that haven't migrated yet. `autoModeEnabled` is `true`, and a managed Claude Code setting turns Auto mode off. Before the switch went on, one user created a new scheduled task in the organization's Claude tab. What happens to that user's four earlier tasks?

| Task | Tab | Before | Permission mode on arrival | State on arrival |
| --- | --- | --- | --- | --- |
| Weekly summary | Claude | On, Auto | **Auto** | Can arrive off |
| Inbox digest | Claude | On, another mode | Arrives without its mode | Can arrive off |
| Nightly tests | Code | On, bypass permissions | Arrives without its mode | On |
| Dependency check | Code | Off, Auto | Arrives without its mode | Off |

**Why.** Tasks that ran on Auto or in bypass permissions mode land on **Auto** only when their tab offers it at migration. The Claude tab does, since it requires `autoModeEnabled` to be `true`. The Code tab would offer Auto unless `autoModeEnabled` is `false` or a managed Claude Code setting turns it off, and here such a setting exists. The inbox digest loses its mode because it ran on neither qualifying mode.

Tasks normally stay on or off as they were. The user's new Claude tab task is the reason the earlier Claude tab tasks can arrive turned off.

All four arrive on **Default model**. For the three tasks without a mode, any run that needs an approval waits until the user sets the mode again or responds.